Volume discounts on the Claude API might be available to high-volume users, and Anthropic negotiates them case by case. The standard usage tiers pay the listed model pricing. Academic and research discounts might also be available. Enterprise pricing can cover custom rate limits, volume discounts, dedicated support and custom terms, and the way to discuss it is to email sales@anthropic.com or contact sales from the Claude Console.